**Staging and production both call the Claude API, but finance wants one bill. Do I need two organizations?**

One organization is enough. Claude Platform has workspaces, which organize API usage inside an organization. You can create one workspace for staging and another for production, and billing and administration remain centralized for the organization as a whole. The same approach works for separating projects or teams.

Each additional workspace that you create can be assigned its own members, service accounts, Developer API keys and resource limits. Your staging workspace could therefore have one set of people, keys and limits, and your production workspace a different set, without splitting the organization that finance pays for.